Getting a second model to answer after a safety classifier refuses a Claude API request takes two pieces. One is a beta header, `server-side-fallback-2026-07-01`. The other is a body field on `beta/messages/create` whose value is a list of models that you name or the string `"default"`. A request that carries only the header never falls back. Nothing other than a classifier refusal triggers the switch. The field is `fallbacks`, and the feature is server-side fallback, which is in beta.